**Q: Experienced user here. My understanding is that even if I ask customize to disable the no-rewrite rule, the law-student plugin still won't write my essays. True?**

True. The `/law-student:customize` skill in Anthropic's claude-for-legal repository calls the "no rewriting your writing" rule on `/legal-writing` and `/irac-practice` "load-bearing", on the grounds that their value is "structural feedback, not ghost-writing." The matching guardrail is labeled "Flag guardrail degradation." If a user asks to turn the rule off, the skill tells Claude to flag the request and to confirm that the user understands the plugin will not write their work for them.